**Which tunnel installs need a daily job?**

Docker Compose installs of a Claude Enterprise MCP tunnel that use the **Setup token** or **Your own CA** option need a job that runs every day. Only an install with your own server certificate goes without it. The job's account must have Docker access, and a failed run should raise an alert. Cron is one suitable scheduler. What the job executes is the certificate renewal command, `renew-cert`, from the deployment directory:

```bash
cd /path/to/mcp-tunnel && docker compose run --rm -T setup renew-cert --output=dir:/data --renew-before=720h
```